# How to steer web search in a Claude chat with your prompt

Web search lets Claude look things up on the live internet during a chat in the Claude apps. It works with Fable 5.2, Haiku 5.5, Sonnet 5.5, Opus 5.5, Fable 5.1, Opus 5, Sonnet 5, Fable 5, Opus 4.8, Opus 4.7, Sonnet 4.6, Opus 4.6 and Haiku 4.5, and the steps below apply to those models.

**Before you start.** Click the "+" button in the lower left corner of the chat window and select "Web search"; a checkmark shows that it is on. On Team and Enterprise plans, an Owner or Primary Owner must first enable the feature for the workspace in Organization settings > Capabilities. The new Claude experience has no toggle, and Claude searches when it helps.

1. **Ask a time-sensitive question.** A prompt such as "Are there any upcoming meteor showers?" or "What are the latest developments in quantum computing?" concerns recent information, so Claude goes to the web for current data.
2. **Require a search when you want to be sure of one.** Put the words "Search the web" or "Use web search" in your message.
3. **Rule a search out when you don't want one.** The prompt works in this direction too: you can tell Claude not to use web search.
4. **Keep your allowance in mind.** Searches count toward your usage limits. So does web fetch, the feature that retrieves the full content of a page when you give Claude its URL. On a free account, the limits reset every five hours.